With month-end close approaching, a nonprofit's treasurer has many small differences between her books and outside wallet data. She needs to know which ones deserve attention first.

The tres-asset-balance-validation skill in the TRES Finance plugin for Claude Code grades each difference by size. It computes the delta, the percentage gap between the TRES Finance amount and the DeBank amount, and assigns one of three colored badges:

| Badge | Color | Hex | Meaning |
|---|---|---|---|
| Match | Green | `#22c55e` | Delta < 1% |
| Minor | Orange | `#f59e0b` | Delta 1–10% |
| Major | Red | `#ef4444` | Delta > 10% |

A row showing a delta of 5.33% falls in the Minor band and appears orange. In the HTML version of the report, the treasurer can use the filter bar to show only Major rows. TRES balances reflect the last sync time, so recent on-chain activity may show as a discrepancy.